An antiques dealer's appraisal agent has a custom tool called `ant__price_history`. The developer wants the agent to process whole estate inventories in parallel, sends an update that changes only the delegation settings, and finds that it isn't accepted.

The tool's name is the obstacle. In Claude Managed Agents (beta), an agent with a custom tool named `ant__...` accepts only an update that sends `tools` with no `ant__` name. The `agents.update()` that turns on dynamic workflows, the runs that spread work over many agents, must therefore rename or remove the tool in the same request. Here it sends `tools` with the tool renamed to `price_history`, next to the `multiagent` block.

The rename also matters for sessions. A new session whose agent has such a tool is refused with a 400, while existing sessions go on.